**Q: I came across "Dext" in the Claude marketplace. What does it do, and who is it for?**

The Dext connector is listed on the Claude marketplace for accounting and bookkeeping firms. Dext is a bookkeeping automation platform, and the connector brings a firm's practice data from Dext into Claude. With it, users can ask Claude about client data health, VAT and Corporation Tax (CT) positions, aged debt, workflow and team capacity. A question can cover one client or the firm's whole portfolio of clients. The connector is read-only, so it reports on records and does not create, edit or delete them.